`tool_input` is an attribute on the `claude_code.tool` span in Claude Code's OpenTelemetry traces (beta), and it holds the tool call's serialized input. Its gate is `OTEL_LOG_TOOL_DETAILS`. The call's result is a separate attribute on the same span, `new_context`, gated by `OTEL_LOG_TOOL_CONTENT` and absent for the Code Mode tools `REPL` and `Poll`. Both attributes require detailed beta tracing (`ENABLE_BETA_TRACING_DETAILED=1` plus `BETA_TRACING_ENDPOINT`), a debugging mode that needs organization allowlisting for interactive CLI sessions. Neither belongs to the stable span schema, and values are truncated at the content limit, 60 KB by default.